Hana manages operations at a furniture importer. She has spreadsheet exports to question, product manuals to draft, and multi-step chores she would like to chain together. She wonders whether apps for such jobs have been built in the Claude app.

According to Anthropic's July 25, 2025 article, early users of Claude-powered artifacts had built all three kinds. These artifacts are apps that interact with Claude through an API. The list includes data analysis apps where users upload CSVs and ask follow-up questions in natural language, writing assistants that help with everything from scripts to technical documentation, and agent workflows that orchestrate multiple Claude calls for complex tasks.

Hana could begin with the CSV idea: enable the interactive capability, describe the app she wants, and have Claude write its code.